Pacific Community Ventures (PCV), a community development financial institution, brings Claude in on the qualitative side of lending, according to Chief Data Officer Sachi Shenoy in June 2026. Many applicants have sparse financials and no credit history, and underwriters rely most on what they learn in conversation. PCV uses Claude to pull the qualitative signals out of an application and quantify them so they can feed its financial model. Shenoy said that model augments underwriters' decisions and "never replaces the human," since the decisions concern a person, not a credit score.